**What the text editor tool is**

The text editor tool on Claude Platform is a tool whose schema Anthropic defines. It lets Claude view, create and modify text files. With it, Claude gives hands-on help: it works on the files themselves to debug, fix and improve code or other text documents, where a plain chat reply could only propose changes for a person to copy over.

Although Anthropic defines the tool, it is client-side, which means it runs in the developer's environment. Claude expresses what it wants done as a `tool_use` content block in the API response. The developer's application reads that block, carries out the read or the edit on the real file, and sends back the outcome.

There are four commands, and the application has to handle each of them:

- `view` examines a file or lists a directory.
- `str_replace` swaps existing text for new text.
- `create` makes a file.
- `insert` adds text at a given line number.

Four kinds of work suit the tool well. In code debugging, Claude finds and repairs bugs that range from syntax errors to faulty logic. In refactoring, it makes targeted edits that improve structure, readability and performance. For documentation generation, it adds docstrings, comments or README files to a code base. For test creation, it analyzes an implementation and writes unit tests for it.

In all four cases the division of labor is identical: Claude decides which command to issue and with which inputs, and the application touches the files.